**Which endpoint does my backend hit for a "Disconnect Claude account" button, and what goes in the body?**

Use the revocation endpoint of the beta for signing in with Claude. It ends the sign-in connection, the lasting link between your OAuth app and the user's Claude account. Send the user's newest refresh token as `token`, plus your client ID and client authentication. In Python with `httpx` and a client assertion:

```python
import httpx

response = httpx.post(
    "https://auth.claude.com/v1/oauth/revoke",
    json={
        "token": refresh_token,
        "client_id": "clid_01ABcDeFgHiJkLmNoPqRsTuV",
        "client_assertion_type": "urn:ietf:params:oauth:client-assertion-type:jwt-bearer",
        "client_assertion": assertion,
    },
    timeout=10,
)
if not response.is_success:
    try:
        error = response.json().get("error")
    except ValueError:
        error = None
    code = error if isinstance(error, str) else ""
    raise RuntimeError(f"Revoke failed: {response.status_code} {code}")
```

The failure branch reports only the status code and the `error` code, which keeps the response body out of your logs. An unlink can't be undone.